**Does Claude Code run our console helper scripts as is, or check them first?**

It checks them first. Two Enterprise Admin Console fields get this check before Claude Code in the terminal runs them: the **Helper script** on the **Connection** page and the **OTLP headers helper script** on the **Telemetry & updates** page.

Review both settings and install the scripts before developers sign in. If the **Helper script** is missing from a computer, Claude Code doesn't use your connection there, and `/status` names the setting. A computer also applies the two fields only if it accepts your organization's commands, as it does when its managed settings name your organization in `forceLoginOrgUUID`.